Three general settings are ignored when the `ant` CLI runs against Claude in Microsoft Foundry: `--base-url`, `ANTHROPIC_BASE_URL` and `ANTHROPIC_CUSTOM_HEADERS`. Foundry credentials are restricted to the user's Foundry resource, which is why the base URL settings don't redirect them. A user who needs another destination replaces the resource setting with a URL containing the `/anthropic` path, supplied through `ANTHROPIC_FOUNDRY_BASE_URL` or the `--foundry-base-url` flag.